`applies_to_all_workspaces` belongs on a Claude API Workload Identity Federation rule only when the rule must cover every workspace in the organization. Otherwise `workspace_id` is preferred. A similar restraint applies to `audience`, which should be set only if your workloads mint their tokens with a custom audience. On an `anthropic_federation_rule` in Anthropic's Terraform provider, the preferred setting looks like this:

```hcl
workspace_id = anthropic_workspace.research.id
```